A maker of leather goods has watched revenue climb all year, yet 85% of it arrives through one online marketplace. He asks whether the growth means he can stop worrying. Under the default thresholds of the growth-pulse skill in Anthropic's small-business plugin, the answer is no. The skill checks channel concentration, the share of revenue that comes through one sales channel.

Concentration is green when no single channel is above 60% of revenue, yellow when one channel sits at 60% to 80%, and red when one channel is above 80%. The skill's thresholds file calls the red case "a fragility flag even when the trend is up." At 85%, his marketplace is red however well sales are rising. The percentages are small-business defaults, meant to be tuned to the owner's actual targets.